A platform engineer named Tobias has his team's Claude Code sessions running in an environment that the company hosts itself. One morning a session starts but cannot pull down the repository from the company's private GitHub server, and his first instinct is to edit the firewall rules for Anthropic's addresses.

That firewall check belongs to a different symptom: Code Review or Anthropic-hosted cloud sessions timing out. Tobias is using a self-hosted environment with GitHub Enterprise Server (GHES), the self-managed GitHub instance that Claude Code supports on Team and Enterprise plans. When a session in a self-hosted environment can't clone, he should check that the environment's runner is able to reach the GHES instance. The repository picker and other hosted steps that happen before a session begins are covered separately, by the network requirements for those pre-session flows.